A school district's procurement officer notices that Anthropic's assistant appears under several product names and asks whether the one for office staff runs on something weaker than the one engineers use. Austin Lau of Anthropic addressed this in a June 3, 2026 article. The same Claude models power chat, Claude Cowork, Claude Code, Claude Design, and every other place Claude appears. These products are separate workspaces meant for different types of work, but the same models run inside all of them. Lau adds a point that he says many people don't know: Claude Cowork and Claude Code run on the same engine under the hood. The choice between them therefore rests on the kind of work, with Claude Code made for developers building and shipping software and Claude Cowork meant for non-technical knowledge work.